**Granting a member's pending request for a higher spend limit**

When a member of an organization has asked for a higher spend limit and the request is still pending, the Claude API can grant it with one POST call. The request's ID goes into the URL as `spend_limit_increase_request_id`, followed by `/approve`, and the `anthropic-version` header can be included or omitted. This operation is named Approve Spend Limit Increase Request.

```bash
curl https://api.anthropic.com/v1/organizations/spend_limit_increase_requests/$SPEND_LIMIT_INCREASE_REQUEST_ID/approve \
    -H 'Content-Type: application/json' \
    -H 'anthropic-version: 2026-10-21' \
    -H "Authorization: Bearer $ANTHROPIC_API_KEY" \
    -d '{
          "amount": "50000",
          "period": "monthly"
        }'
```